Two sessions can deliver an identical fix at different costs. In one, Claude reads a test and the file it covers, edits, and finishes in a handful of turns. In the other, it greps around the repo and reads a dozen files first, using more tokens and thinking about files it didn't need. An editor bought for a flat fee, or used free, cost the same for one fix or fifty. Lydia Hallie uses this comparison in "Maximizing the value of your Claude Code sessions" (August 14, 2026) to show that each Claude Code task carries its own price.